A business development manager keeps sending NDA reviews back to Rashid, counsel at an engineering consultancy, with two complaints. Flagged clauses come without replacement language or an explanation she can follow, and silence on a topic leaves her unsure whether anyone looked.

The example `/nda-first-review` skill in Claude, a saved workflow that reviews an inbound NDA against the team playbook, addresses both. When a clause deviates from a playbook position, the skill gives the fallback wording and one plain-English line for the deal team. When nothing in the draft covers a position, it writes "no clause found" and names the sections it read. Rashid can include the same step in a skill he saves. Wherever a review reports "no clause found," he should still search the draft himself before sharing it.